Defining an outcome for a Claude Managed Agents session could be done in two steps, a create call followed by a separate event send, but the second step is avoidable. The outcome event, complete with its required `rubric`, can travel inside the create request, and the agent loop starts in that call. To do this, include exactly one event of type `user.define_outcome` in the request's `initial_events` array.